**Q: Just got access to Claude Cowork! What should I try first? I was thinking of something small and throwaway to see how it works.**

Pick a real task instead. Anthropic's Claude Cowork Product Guide advises starting with a real task, not a demo. It acknowledges that the instinct to test Claude Cowork on something trivial is strong, and says to resist it. In the guide's words, "You'll learn more from one real task than from five toy ones." The guide's sample prompts show the kinds of real work that Claude Cowork handles: summarizing a project from Drive docs and Slack, surfacing messages that need a decision, drafting a board update from a template, or preparing a one-page brief for a customer meeting.